**Credential kinds for SSH remote sessions, by provider**

SSH remote sessions in Claude Desktop on third-party (3P), 1.40609.0 or later, run Claude Code on an SSH host and accept a credential helper with every provider. Four providers add these kinds:

| Provider | Also works on a remote host |
| - | - |
| LLM gateway | Static API key, single sign-on |
| Claude API | Static API key, Sign in with Claude Console |
| Microsoft Foundry | API key, in-app Entra ID sign-in |
| Amazon Bedrock Mantle | Bearer token |

If the configured credential is a kind that is refused, the session fails at session start unless a launcher starts Claude Code.